**Do both context editing strategies treat the prompt cache the same way?**

No, the effect depends on which strategy you use in Claude API context editing (beta header `context-management-2025-06-27`). Tool result clearing, `clear_tool_uses_20250919`, invalidates cached prompt prefixes whenever it actually removes content. Thinking block clearing, `clear_thinking_20251015`, has two outcomes. While thinking blocks from earlier turns stay in context, the cache is preserved, so you get cache hits and lower input token costs. Once blocks are cleared, the cache is invalidated from the point where the clearing happened. Each strategy has its own lever: `clear_at_least` makes a tool result clearing large enough to justify the invalidation, and `keep` decides how much thinking remains.